**Having the server check calls to your own tool**

To have the server evaluate calls to a tool that your application runs, attach the policy to that tool's own definition. Toolsets in Claude Managed Agents (beta) take policies in `default_config` or `configs`, whereas a `"type": "custom"` tool holds the setting as one of its own keys. Confirm beforehand that your code honors each outcome. The key is `permission_policy`, shown here with the Python SDK:

```python
ticket_tool = {
    "type": "custom",
    "name": "add_ticket_note",
    "description": "Add an internal note to one support ticket and return the note ID.",
    "input_schema": {
        "type": "object",
        "properties": {
            "ticket_id": {"type": "string", "description": "The ticket ID"},
            "note": {"type": "string", "description": "The text of the note"},
        },
        "required": ["ticket_id", "note"],
    },
    "permission_policy": {"type": "auto"},
}

agent = client.beta.agents.create(
    name="Support Agent",
    model="claude-opus-5-6",
    tools=[ticket_tool],
)
```